**Checking that Claude conversation caching is working**

To verify incremental prompt caching in a Claude Messages API chat, where each turn's last block carries a `cache_control` breakpoint, compare the response usage with the shape of the conversation. Everything up to the previous turn should be read from the cache, and that count appears as `cache_read_input_tokens`. The new assistant and user turns are being written to the cache, so they show up under `cache_creation_input_tokens`. A minimal figure, the tokens in the new user message, is reported as `input_tokens`.